# Decision Guide: Accounting Method and Customer Deposits in month-end-prep

Anthropic's small-business plugin (anthropics/knowledge-work-plugins) contains the month-end-prep skill, whose QuickBooks reference tells Claude how to choose an accounting method and how to treat customer deposits.

**Has the user said that they run cash-basis?**
- If not, Claude is to pull the Profit and Loss report on the Accrual method, which is the default.
- If so, the Accrual default no longer applies.

Either way, the report comes through the QuickBooks connector, includes every account, and spans the first through the last day of the target month.

**Which figures come out of that report?** The skill carries forward `TotalRevenue` (the top line), `GrossProfit` (revenue less cost of goods sold), `TotalExpenses` (the operating expenses subtotal) and `NetIncome` (the bottom line). It has Claude compute `GrossProfitMargin` as GrossProfit / TotalRevenue.

**Does a positive amount always count as revenue?** In the transaction register, a positive `Amount` means income in most QuickBooks exports and a negative one means expense. The reference cautions, however, that a retainer or customer deposit becomes revenue only once the work is delivered. `TxnType` shows the kind of transaction, with values such as Invoice, Payment, Expense and Deposit. `TxnDate` records when the transaction took place and is not the posting date.

**Is there a large Deposit-type transaction with no matching Invoice?** Claude is told to flag it for the user's awareness. The line between deposit and revenue matters less for a cash-basis business, according to the reference, but the flag is raised in that case too.